`./scripts/test` runs the tests in anthropics/anthropic-sdk-php, the repository of the Anthropic SDK for PHP. Most of those tests require a mock server set up against the OpenAPI spec. The mock server comes from Prism (stoplightio/prism on GitHub) and is started through `npx` with the path to the spec file:

```sh
$ npx prism mock path/to/your/openapi.yml
```

```sh
$ ./scripts/test
```